**Running Claude Code with most prompts and checks skipped**

An isolated container or VM is the only setting where it makes sense to run Claude Code with most of its permission prompts and safety checks skipped. The permission mode that does this is named `bypassPermissions`. On a machine that isn't isolated, someone who just wants fewer interruptions can use auto mode, in which Claude works without stopping for routine approvals while a classifier model checks actions before they run.